**The four verdicts in `content_scan.assessment`**

`content_scan.assessment` carries the outcome of a plugin content scan in the Claude Enterprise Plugins API, and it is set only when `content_scan.status` is `completed`; in any other state it is `null`. The values are:

- `pass`: the scan found nothing.
- `warn`: it found something that does not block use, or it failed and the failure was allowed in claude.ai.
- `fail`: it found something that blocks use.
- `unknown`: there is no verdict.